The major version of an Anthropic client SDK is paired with a single Claude API version, which that SDK sends by default. The rule applies to the client SDKs in general, whether the language is Python, TypeScript, Java, or another. Because of this pairing, the way to move to a new API version, such as `2026-10-21`, is to upgrade the SDK to a new major version.